Adding "do not open the answers file" to a system prompt leaves a Claude Platform eval exposed, because the model being tested can still reach that file. The answer key has to be absent from everything the model can access. That rules out the sandbox filesystem, a repository checkout and its old commits, and any grader prompt the model can read. If the model has a search tool, answers published on the open web are also within reach. An eval that closes these routes structurally meets the requirement that ground truth be unreachable by the model under test.